**Q: I assumed my own tools in Claude Managed Agents couldn't have permission settings, since my app runs them. Can I control approval per tool?**

You can. Each custom tool in Claude Managed Agents takes its own `permission_policy` field, which sits beside `input_schema` in the tool definition. Three values are available: `always_allow`, `always_ask` and `auto`. A tool that omits the field gets `always_allow`, the default. This definition uses `auto`:

```json
{
  "type": "custom",
  "name": "get_weather",
  "description": "Fetch current weather for a city.",
  "input_schema": {
    "type": "object",
    "properties": {
      "city": { "type": "string", "description": "City name" }
    },
    "required": ["city"]
  },
  "permission_policy": { "type": "auto" }
}
```

Since your application executes the tool, it still has to read `evaluated_permission` on each `agent.custom_tool_use` event and follow the decision there.